A session's event stream in Claude Managed Agents is the primary channel for receiving agent output in real time. A client opens it with the session's ID in the path:

```
GET /v1/sessions/{id}/events/stream
```

The agent loop runs on Anthropic's orchestration layer, and the session streams its events back over this SSE connection. The stream offers no replay, so a client pairs each connection with a fetch of `GET /v1/sessions/{id}/events` and dedupes by event ID.